**Request, token, and cost figures rose after a Claude Code upgrade**

A telemetry dashboard that shows more requests, more tokens, and higher costs right after upgrading Claude Code may reflect wider logging. Older releases sent some requests without recording them, including background model validation, quota, and API key checks, as well as requests whose responses were cancelled or failed. Those now appear as `api_request` events, with `request_status` flagging the cancelled or failed ones. The wider logging applies from Claude Code v2.1.349.